**Q: I'm reviewing an upgrade to 0.136.0 of the Anthropic TypeScript SDK. Does anything change for streaming code or tool helpers?**

Both changed in 0.136.0, released on 2026-10-20. The client began yielding server-sent events with unrecognized event names, so stream-handling code should be ready for names it doesn't know. The tool helpers began accepting every tool definition field.

On the API side, the release added workspace rate-limit updates to the Admin API. It also added `data_refreshed_at` and `has_more` to analytics report pages.